The sidebar in the build plan for Canopy, a JIRA-like app specified in Anthropic's archived riv2025-long-horizon-coding-agent-demo repository, is 240px wide and collapses to 60px with icons only. Cmd+[ or a hamburger icon toggles it, the animation lasts 200ms, and the icons are Lucide React at 20x20px. It has four groups: Planning (Roadmap, Backlog, Active Sprints), Board (the Kanban view), Reports (Burndown Chart, Velocity Chart, Sprint Report) and Project (Project Settings, Components, Labels).